**Is Cloud Audit Logs a complete trail for Claude Models on Google Cloud (Anthropic managed), or are there blind spots?**

There are blind spots. Cloud Audit Logs records this offering's API activity in your Google Cloud project under the `claude.googleapis.com` service, and it covers only requests that pass through that service.

The Claude Console is where the gap shows. An entry in the Admin Activity logs tells you when someone opened the Claude Console, but the logs can miss what that person did afterward. To record changes made inside the Claude Console, turn on the Compliance API and read its Activity Feed.